Test data and production output are different things, and the difference bears on model choice. When Claude is asked to write the inputs for a prompt evaluation, such as a list of AWS coding tasks, the result is only material for testing a prompt. For that reason Claude Academy's "Claude with Google Cloud's Vertex AI" course says a faster model makes sense for automatic dataset generation, and the example it names is Haiku.